**Q: Where do the sidebar and old transcripts come from in the Chat SDK × Claude Managed Agents quickstart? And can I ask follow-ups in a reopened chat?**

Both come from the Managed Agents API, which serves as the quickstart's entire conversation store. The sidebar is this call:

```ts
sessions.list({ agent_id })
```

That filter runs server-side and excludes archived sessions by default. Opening an old chat calls `sessions.events.list()`, and the code in `src/sessions.ts` turns the session's `user.message` and `agent.message` events back into chat bubbles.

Follow-ups in a replayed chat do work. The session holds all of the research context server-side, so the research analyst agent remembers what it already researched.